To check from a terminal who a member-owned Plugin has been shared with, set `PLUGIN_ID` to the Plugin's `plugin_`-prefixed ID and `ANTHROPIC_API_KEY` to a key with an accepted scope, such as an Admin API key with `read:plugins`. Then run:

```bash
curl https://api.anthropic.com/v1/organizations/plugins/$PLUGIN_ID/shares \
    -H 'anthropic-version: 2026-10-21' \
    -H "Authorization: Bearer $ANTHROPIC_API_KEY"
```

This curl command sends a `GET` request to List Plugin Shares, part of the Plugins API in the Claude API, which is limited to Claude Enterprise organizations.